# Message Batches and Workspaces: visibility and spending

Every Message Batch, a group of Claude Messages requests processed asynchronously by the Message Batches API, is scoped to a Workspace in the Claude Console. You can view all batches created within the Workspace your request runs in, along with their results. The Workspace matters for cost as well. Owing to high throughput and concurrent processing, batches might go slightly over the spend limit configured for that Workspace in the Claude Console.